On Monday morning, Samir's help desk gets tickets from sales staff who can't get into Claude for PowerPoint. Sign-in ends in an error, and he wants to know where on the company's LLM gateway to look.

For a gateway using `gateway_api_format: anthropic`, the default format of the Claude Office add-ins (Claude for M365), two model-discovery failures stop sign-in with an error:

1. No listed model works, and a test request to a listed model fails for a reason that applies to the whole account, such as a 401 status, a budget limit or a server error.
2. The call to `GET /v1/models`, the endpoint that lists available models, fails itself. In this case the user can't enter a model ID.

Samir checks first whether `GET /v1/models` answers, then looks at the test requests for account-wide failures.